# Review Notes: An Onboarding List for Developers Using Claude

A team lead drafted a learning list for new developers from Claude Academy's Claude Platform page. A colleague reviewed it and left these comments.

**Draft line:** "Cloud course: Claude with Amazon Bedrock, which also covers Google Cloud."

**Comment:** Claude Academy offers a separate course for each provider. "Claude with Amazon Bedrock" has 65 lessons and 8 quizzes. "Claude on Google Cloud" has 66 lessons and 9 quizzes. List the one that matches the provider our developers use, or list both by name.

**Draft line:** "Evals: no course available."

**Comment:** A course on evals (evaluations) exists. It is called "Introduction to evals", and at 4 lessons and 1 quiz it is far shorter than either cloud course. Please add it.

**Draft line:** "Reading: all recommended articles are on platform.claude.com."

**Comment:** Only the "Prompt engineering overview" is on platform.claude.com. The other five recommended pieces are on www.anthropic.com. Their titles are "Contextual retrieval", "How we built our multi-agent research system", "Effective context engineering for AI agents", "Writing effective tools for agents", and "Building effective agents".

**Revised list:**

- Cloud provider course: "Claude with Amazon Bedrock" (65 lessons, 8 quizzes) or "Claude on Google Cloud" (66 lessons, 9 quizzes)
- Evals course: "Introduction to evals" (4 lessons, 1 quiz)
- Five articles on www.anthropic.com, named above
- "Prompt engineering overview" on platform.claude.com